For creating and verifying an address from Claude there is a tool named `create_and_verify_address`, and for retrieving one there is `get_address`. Tracking is handled by a similar pair, `create_tracker` and `get_tracker`. These four address and tracking tools come with the EasyPost plugin from the Claude marketplace, which connects a user's EasyPost account so that shipping can be managed in the conversation.